# How to make a first call to Get Chat Project Usage

Get Chat Project Usage is a beta organization analytics endpoint of the Claude API. It reports activity metrics for each chat project in an organization and answers `GET` requests at `https://api.anthropic.com/v1/organizations/analytics/apps/chat/projects`.

**1. Check the two prerequisites.** The organization must be on a Claude Enterprise plan, and the API key you use must carry the `read:analytics` scope.

**2. Put the key in an environment variable.** The command below reads it from `ANTHROPIC_API_KEY`.

**3. Send the request.** The smallest form uses two headers and no query parameters:

```bash
curl https://api.anthropic.com/v1/organizations/analytics/apps/chat/projects \
    -H 'anthropic-version: 2026-10-21' \
    -H "Authorization: Bearer $ANTHROPIC_API_KEY"
```

The key travels as a bearer token: the `Authorization` header holds the word `Bearer`, a space and the key. The other header, `anthropic-version`, is optional for this endpoint, and here it is set to `2026-10-21`.

**4. Read the result.** A 200 response is a JSON object with two fields at its top level. The first, `data`, is an array of project activity rows, sorted by project ID. The second, `next_page`, is an opaque cursor, meaning a string that you pass back unchanged and do not try to interpret.

**5. Fetch the rest.** When `next_page` holds a string, more results exist, and you send that string as the `page` query parameter of the next request. A null `next_page` means that you have reached the last page. Each page holds 100 results by default, and the `limit` parameter accepts values from 1 to 1000.